**Q: I post for our company on both LinkedIn and X and they feel like different worlds. How does Anthropic's marketing plugin treat the two?**

The plugin's `content-creation` skill gives each its own advice. On LinkedIn, it recommends a tone that is professional but human, with paragraph breaks for readability. It says personal stories and lessons perform well there, and it calls 1,300 characters the sweet spot before "see more".

For Twitter/X, the skill favors concise, punchy posts with strong opening words. Longer narratives go into threads, and it advises engaging with replies.